A conversation with the Anthropic account team comes ahead of any traffic separation for a Claude Platform company whose workspaces default to standard data retention. Such a company might expect that accepting the Platform Zero Data Retention terms would move those workspaces to zero data retention (ZDR), but acceptance by itself changes nothing about that setting. The thing to ask the account team about is Legacy ZDR.